# Glossary of terms for custom Agent Skills

**Custom Skill.** An Agent Skill that you author yourself, as opposed to a pre-built one from Anthropic. It consists of a directory with a `SKILL.md` file and any supporting files.

**Personal Skill (Claude Code).** A Skill directory stored under `~/.claude/skills/`. Claude Code Skills live on the filesystem, so Claude finds and uses this one automatically and no API upload is involved.

**Project Skill (Claude Code).** The same kind of directory placed under `.claude/skills/` instead. Discovery is automatic here as well.

**Skill snippet.** The short text that represents one available Skill at the end of the agent's system prompt. An agent equipped with `bigquery`, `nda-review` and `xlsx` Skills has a snippet appended for each of them.

**Skills API.** The `/v1/skills` endpoints of the Claude API. Developers create and upload custom Skills through them in order to use those Skills in API requests.

**Trigger.** The moment when Claude, running on a supported model such as `claude-opus-4-8`, decides to use a Skill and reads its `SKILL.md` with a Bash tool call, for example:

```
cat /mnt/skills/pdf/SKILL.md
```

The tool result carries the file's text into the context window.

**Zip upload (claude.ai).** The way a custom Skill is added to claude.ai, where you upload it as a zip file. This option is available on five plans (Pro, Max, Ultra, Team and Enterprise) and depends on code execution being enabled.